**Microsoft 365 connector tools in Claude: what controls them**

The Microsoft 365 connector gives Claude tools for Outlook, SharePoint, OneDrive, and Teams. A tool works only after the organization's tenant (its organization in Microsoft Entra) has approved the Microsoft permission that the tool requires. Team and Enterprise plans add a second control inside Claude, where each tool can be limited or blocked. For a tool with no limit set, members decide for themselves how Claude uses it, except where Anthropic limits or blocks that tool.